To match a science lesson to the standards of the teacher's own state, the jurisdiction in the Learning Commons Knowledge Graph standard lookup is set to whichever state the conversation reveals, and the default standard framework changes accordingly. The clue can be the words "I teach in [state]", a mention of the state's name, or a state-specific code like SOL, TEKS, CA-NGSS or OAS. Claude gets this instruction under "State detection" in `references/science.md` of the `k12-lesson-plan-creation` skill in anthropics/k12-teacher-skills.